**Q: Checking my notes on the Zoom Apps SDK Layers APIs: `runRenderingContext` takes either an immersive or a camera view, and the close call needs nothing passed in. Accurate?**

Both points are accurate. In the Layers APIs of the Zoom Apps SDK (`@zoom/appssdk`), `zoomSdk.runRenderingContext(options)` takes a `view` option whose value is `'immersive'` or `'camera'`. Its counterpart, `zoomSdk.closeRenderingContext()`, is called with no arguments, so the view name is not repeated there.

```javascript
await zoomSdk.runRenderingContext({ view: 'immersive' }); // or 'camera'
await zoomSdk.closeRenderingContext();
```

These are the first two methods that the API reference in the Zoom plugin for Claude lists under Layers APIs, ahead of drawing methods such as `drawParticipant` and `drawImage`.